The Zoom plugin is a Claude plugin for planning, building and debugging Zoom integrations. It lives in the `partner-built/zoom-plugin` folder of Anthropic's knowledge-work-plugins repository on GitHub. Among its skills is `cobrowse-sdk`, which contains a get-started guide covering setup of the Zoom Cobrowse SDK from obtaining credentials through to a first cobrowse session. The session that guide builds is customer-initiated, and the guide describes that as the most common pattern.